**We have a large security team, and I'd heard the Cyber Verification Program caps you at 25 people. Does that hit us on Defense Access?**

It doesn't. Defense Access in Anthropic's Cyber Verification Program (CVP) has no default limit on the number of Approved Users. The figure you heard belongs to a different access level: under Red Team Access, the Granted Workspace is limited to 25 Approved Users, and the customer may request more seats in writing. A large Defense Access team still has to follow the rules that apply at every level. Each Approved User must sign in as themselves, shared seats and sessions are not permitted, and user profiles must stay enabled on the Granted Workspace.